The initiating-coverage report template in Anthropic's anthropics/financial-services repository gives standard wording for the source line, the attribution printed at the bottom of a figure:

```
Source: Company data, [Firm Name] estimates.
```

When a table draws on multiple data sources, the template switches to a line that lists them, such as:

```
Source: Company filings, FactSet, [Firm Name] estimates.
```